**Get User Profile on Claude Platform on AWS**

Get User Profile, the beta endpoint that fetches a user profile by ID, is reached on Claude Platform on AWS through the regional host `aws-external-anthropic.$AWS_REGION.api.aws`. The curl request is signed with `--aws-sigv4` and AWS credentials passed through `--user`. It also sends the `anthropic-version`, `x-amz-security-token` and `anthropic-workspace-id` headers.

```bash
curl https://aws-external-anthropic.$AWS_REGION.api.aws/v1/user_profiles/$USER_PROFILE_ID \
    -H 'anthropic-version: 2026-10-21' \
    --aws-sigv4 "aws:amz:$AWS_REGION:aws-external-anthropic" \
    --user "$AWS_ACCESS_KEY_ID:$AWS_SECRET_ACCESS_KEY" \
    -H "x-amz-security-token: $AWS_SESSION_TOKEN" \
    -H "anthropic-workspace-id: $ANTHROPIC_AWS_WORKSPACE_ID"
```